# Worked example: a sandboxed Claude Code session on a new Ubuntu machine

Priya turns on Bash sandboxing in Claude Code v2.1.327 so that Claude's shell commands are limited in where they write and connect. Early on, a command writes to a folder that she expected the sandbox to block.

She types `/status` and finds a **Sandbox not running** line, which versions before v2.1.327 do not show. The reason given is that bubblewrap, a program that the Linux sandbox uses, is missing. That explains the write: when the sandbox fails its startup check, Claude's commands run unsandboxed by default. She installs both Linux prerequisites and restarts Claude Code.

```bash
sudo apt-get install bubblewrap socat
```

Next she opens `/sandbox`, goes to the **Overrides** tab and selects **Strict sandbox mode**. Claude's retries of failed commands now stay inside the sandbox. Commands that she types after `!` can still run outside it, and so can commands that she excludes.

Her `~/.claude/settings.json` already has `docker compose *` in `sandbox.excludedCommands`, the list of commands meant to run unsandboxed. Even so, a Compose command stays sandboxed. Priya checks two possible causes:

1. **The environment.** On Linux and WSL2, Claude Code disregards the exclusion list while `CLAUDE_CODE_SUBPROCESS_ENV_SCRUB` is set to `1`. The variable is not set on her machine, which rules this out.
2. **The command's form.** Claude ran `cd app && docker compose up`. Some forms of a matching command can stay sandboxed, and one chained after another command with `&&` is among them.

She asks Claude to run the `docker compose` command without chaining it.